Before any on-chain wallet is sent to Tres Finance, the user gets one last look at a plain-text count of wallets per network and has to answer explicitly with "yes", "confirm" or "go ahead". What sets this off is a message carrying `TRES_WALLET_UPLOAD_CONFIRMED:` and a JSON payload, which Claude parses to build the summary. In the TRES Finance plugin for Claude Code, this is Step OC-6 of the `tres-wallets-upload` skill.